**Q: Is it true that corporate marketing teams got same-day turnaround on executive pieces with Pressmaster?**

Yes, according to Anthropic's Pressmaster case study. It reports that corporate publishing timelines for executive thought leadership fell from one to two months to same-day turnaround. The older cycle covered scheduling executive interviews, collecting input, drafting, revisions and approvals. With Pressmaster, a platform built on Claude, marketing teams interview leadership, generate a first draft and send it for approval in one motion. That is fast enough to respond to policy changes, market shifts and industry developments as they happen. CEO and co-founder Raoul Plickat said of the old pace, "In today's fast-moving environment, that timeline is no longer practical," adding that "Companies need to respond in real time."